The site manager for a travel publisher spends less time on layout than on running things: content, forms, translations, scripts and traffic. Before connecting Claude to his website platform, he checks whether the tool names go beyond page design.

On its Claude marketplace page, the Webflow plugin for Claude lists 24 tools, and these eleven are included:

```
data_cms_tool
data_analyze_tool
data_agent_instructions_tool
data_comments_tool
data_enterprise_tool
data_forms_tool
data_localization_tool
data_scripts_tool
data_sitemap_tool
data_sites_tool
data_webhook_tool
```

Each of the eleven begins with `data_` and ends with `_tool`. Two names look alike but are separate entries: `data_sitemap_tool` and `data_sites_tool`. The same Webflow listing describes managing CMS collections, asking about traffic in conversation, and Agent Instructions, which a user writes to tell agents how a site should be built.